`CLAUDE.md` is the Claude Code file you edit to give Claude project context and conventions, and its instructions load every session. A related set of files, `rules/*.md`, holds topic-scoped instructions that can optionally be path-gated, meaning they load on demand for matching files. Both `CLAUDE.md` and the rule files work at project scope (one repository) or global scope (all your projects, under `~/.claude/`). The project copies are meant to be committed to git.